**Q: I have fallback models configured in Claude Code, but when compaction hit an overloaded error, it just showed me the error. I assumed the chain doesn't cover compaction at all. Right?**

The chain that you set with `--fallback-model` or `fallbackModel` does cover compaction, the step where Claude Code summarizes the conversation. It has one extra rule, though: Claude Code won't fall back to a model whose context window is smaller than the primary model's. Summarizing on such a model would cut off part of the conversation first.

When every fallback in your chain has a smaller window, none is eligible, so compaction shows the original error and you can retry. For compaction to fail over, the chain needs an entry with a context window at least as large as the primary's.